**Exception classes in the Claude API Python and TypeScript SDKs**

The Python SDK (`anthropic.*`) and the TypeScript SDK (`Anthropic.*`) use the same class names for Claude API errors:

| Class | Raised for |
|---|---|
| `BadRequestError` | HTTP 400 |
| `AuthenticationError` | HTTP 401 |
| `PermissionDeniedError` | HTTP 403 |
| `NotFoundError` | HTTP 404 |
| `UnprocessableEntityError` | HTTP 422 |
| `RateLimitError` | HTTP 429 |
| `InternalServerError` | HTTP 500 and above |
| `APIConnectionError` | network failure |

Only the prefix differs, as in `anthropic.NotFoundError` in Python and `Anthropic.NotFoundError` in TypeScript.